Before his team lets Claude Code work hands-off, Olu, a site reliability engineer, lists his nightmares: a surprise release to the live system, a force push, an install script run straight off the internet.

Those worries match what Claude Code's Auto permission mode is built to stop. In Auto, Claude runs on its own while a separate classifier model reviews most actions before they execute. The classifier is designed to block moves such as:

- production deploys and migrations
- force pushing, or piping downloaded code straight into a shell
- sending sensitive data to external endpoints
- irreversibly destroying files that existed before the session

Auto mode's guardrails are still evolving, so Olu should check the Claude Code docs for the current block and allow lists. Auto is one of the modes reached by cycling shift-tab.